A coordinator agent called "Engineering lead" that can spawn copies of itself will find those copies listed as "Engineering lead", not under the word `self`. That is how the `{"type": "self"}` roster entry is presented. The other agents available for delegation each need a distinct name, so two specialists both called "Reviewer" should become something like "Concurrency reviewer" and "Style reviewer". Using `self` as an agent's `name` is also to be avoided. These are the naming rules for a multiagent roster in Claude Managed Agents (beta).